**Q: I have `Bash(rm *)` in my allow rules, so why does Claude Code ask me about `find ... | xargs rm`?**

Because that rule no longer reaches through `xargs`. Claude Code 2.1.347 (December 14, 2026) made a breaking change: Bash allow rules such as `Bash(rm *)` and `Bash(sed *)` stopped covering those commands when `xargs` runs them. Claude Code asks you instead, and in `claude -p` the command is refused.

Version 2.1.348 (December 15, 2026) eased the effect for `claude -p` and `dontAsk` mode. When a permission rule allows a program but not through `xargs`, Claude runs the program directly instead of giving up. The allow rule itself still doesn't cover the `xargs` form.